**Choosing a raw video size in a Zoom Linux app**

Five raw video resolutions appear in the Zoom plugin's reference for the Zoom Meeting SDK on Linux: 90P, 180P, 360P, 720P and 1080P. Each has a matching constant: `ZoomSDKResolution_90P`, `ZoomSDKResolution_180P`, `ZoomSDKResolution_360P`, `ZoomSDKResolution_720P` and `ZoomSDKResolution_1080P`. To pick one, an app passes the constant to the `setRawDataResolution` method of its video helper object. Requesting 720P looks like this:

```cpp
videoHelper->setRawDataResolution(ZoomSDKResolution_720P);
```